A listed reason why a design system didn't move from standalone Claude Design to Claude is not always current. One report covers the latest organization-wide move regardless of how much time has passed since it ran, so what it says may no longer apply. That report opens from the Claude Design menu in Claude under the name "View last move."